**Sandbox pods that won't start after a release upgrade**

Sandbox pods fail to start on a Kubernetes deployment of self-hosted Claude Managed Agents when file copying is enabled and the copying container's image is missing. For that reason, every upgrade of such a deployment includes one more build: the image defined by `kubernetes/filesync/Dockerfile`, taken from the archive of the new release. That image is `cma-filesync`, which moves files in and out of sandboxes for the Files API (in preview on self-hosted servers).